A reviewer at a film equipment rental company left one comment on the pull request that connects Claude to the gear inventory: the team keeps every signing key in its existing certificate tooling, so this key shouldn't ship with the deployment. The author had assumed that creating the certificate authority (CA) by hand was enough.

For MCP tunnels in Claude Enterprise, it isn't. The CA key is in the deployment with a setup token, and it is also in the deployment with the your own CA option. Only your own server certificate leaves the CA key in your own certificate system.

Under that option, the team creates the CA, an Owner (Owner or Primary Owner) adds it in claude.ai, and the team issues the server certificate for the tunnel stack's proxy. Checking and renewing that certificate becomes the team's job.